`require "pathname"` loads the Ruby standard library that supplies `Pathname`, and it goes above the upload call when a script sends a file from disk to the Claude Files API. The Anthropic Ruby SDK's `client.files.upload` depends on that `Pathname` to recognize a disk location, since it uploads a plain `String` as the file's contents. The pattern works without a beta header from SDK 1.64.0 onward.

```ruby
require "pathname"

manual = client.files.upload(
  file: Anthropic::FilePart.new(Pathname("manual.pdf"), content_type: "application/pdf")
)
```